**Q: If my analytics agent scores near 100% on offline evals, can I tell people it won't give wrong answers?**

No. Anthropic's data team does advise, in its June 3, 2026 article on self-service analytics with Claude, that offline eval accuracy should be ~100%. It adds that every correct answer should also hit your semantic layer (the compiled metric and dimension definitions), if you have one. But the team cautions that reaching this level doesn't mean the system won't produce a wrong answer. It shows only that there are no obvious gaps, and even that conclusion assumes you have proper eval coverage.